# Worked example: finding the minimum Anthropic Python SDK version for a research assistant

A developer is building a research assistant in Python. It will call `claude-sonnet-5-5`, fetch web pages, run its own tools and compact long conversations. The task is to find the oldest SDK release that covers each requirement.

**Model.** `claude-sonnet-5-5` was added in version 1.9.0 (2026-09-28). For comparison, `claude-opus-5-5` came in 1.8.0 (2026-09-22), in an entry labeled beta that included inline tool definitions and MCP tool-list pinning. `claude-haiku-5-5` came in 1.12.0 (2026-10-07), with typed computer and browser toolset tool calls.

**Tools.** Version 1.5.0 (2026-09-10) began accepting tool objects directly in `messages.create`, `parse`, `stream` and `count_tokens`. It also added `Message.to_param()` and `BetaMessage.to_param()`. Optionally running tool calls while the reply streams arrived in 1.9.0, alongside the `between_tools` thinking type and generally available cache diagnostics (`diagnostics` on `Message` and `MessageCreateParams`).

**Web fetch.** The `content_too_large` error code for the `web_fetch` tool dates from 1.5.0, and `url_sources` on the web fetch tool dates from 1.6.0 (2026-09-15).

**Compaction.** The compaction parameter and signed compaction blocks were added as a beta in 1.6.0. The tool runner's `compact_before_next_turn()` followed in 1.7.0 (2026-09-18).

**Credentials.** `CredentialsError` and `IdentityTokenFileError` were added in 1.5.0, and async credential token providers became supported in 1.6.0.

**Result.** The latest requirement is 1.9.0, so that is the minimum. Two changes would raise it to 1.12.0: switching to `claude-haiku-5-5`, or moving the assistant to Managed Agents and setting `url_sources` in the Managed Agents `web_fetch` tool config, which gained that field in 1.12.0.